The designer of a warehouse-scheduling tool has sketched three settings screens: one where a customer agrees to pay for its Claude usage, one for a monthly maximum, and one with a disconnect button. With Linked billing, a beta feature of Claude Platform OAuth, customers do those three things on Anthropic's pages and not inside the developer's product. They approve the app there, set any spend cap (a limit on what the app can bill them each month) there, and unlink it there. Once linked, a customer that wants a different cap, or wants out, goes to its Linked platforms page at `https://platform.claude.com/keys/linked-platforms`. Anthropic emails customers as well. The designer can replace the sketches with help text that points customers to Linked platforms.